**`hold` and idle notices**

`hold` is one of the inbound controls that a Claude Code session applies to cross-session traffic, and it affects idle notices as well as messages. An idle notice is the single report that another session on this machine went idle or exited (v2.1.236 or later in both sessions). With `hold` on either side, the notice still arrives, but with less. A watched session on `hold` leaves out the one-line status. An asking session on `hold` shows the notice in your transcript without delivering it to Claude.